**Token refresh for OAuth-based MCP servers is automatic in self-hosted Claude Managed Agents, right? I stored the credential and allowlisted the MCP host, so I consider it done.**

One step may remain. To renew an access token, your self-hosted server has to call the OAuth token endpoint, and it connects only to hosts on its allowlist. The token endpoint's exact hostname therefore has to appear in `mcp.allowed_hostnames` in the settings file:

```yaml
mcp:
  allowed_hostnames:
    - mcp.example.com
    - login.example.com
```

Here `login.example.com` stands for the host that serves the token endpoint. Apply the change after editing. If that entry is absent, the refresh can't happen, and the agent is cut off from the Model Context Protocol (MCP) server as soon as its current access token expires.